**A wrong comment in a pull request**

A subtitle-timing tool for indie films gains a speedup: the server remembers the conversation, so each request carries only the newest scene. The author's code comment reads, "Never hits disk, so this counts as zero retention." A reviewer questions it.

Half of the comment is right. The speedup is message threads on the Claude API (beta, header `message-threads-2026-08-12`). The API keeps a thread only in memory, encrypts it under a server-managed key, and doesn't write it to durable storage at any point. It deletes the thread within 1 hour of its last use. Even so, message threads are not eligible for zero data retention (ZDR), and the comment should say that. The ineligibility is limited to threads: using them doesn't affect how the team uses other features that are ZDR eligible.